The payroll-prep skill in Anthropic's Small Business plugin names three things to get right in QuickBooks Payroll. First, employment status and the active flag are separate fields: someone flagged active can still be not-on-payroll or on paid leave, so both must be read before including anyone. Second, one employee can carry many pay rates, most at zero hours, so totals come from the rate with hours against it, not the first one returned. Third, the roster is paged, and every page must be read before totaling, or whoever fell off the end is silently shorted.